A translation agency's agent has a sandbox script that calls Claude with a partner company's key. The quickest fix seems obvious to the developer: paste in the agency's own key and move on.

In Claude Managed Agents (beta), that swap is the wrong way to migrate calls from a `limited` cloud sandbox. Another organization's key should not be replaced with an API key or access token from the session's organization, which is the organization that runs the session. The agent's tool settings, approvals and budget do not apply to calls that sandbox code makes with such a credential, so the script's calls would fall outside those controls.

The call should leave the sandbox instead. If the agent needs the result during the session, a narrow custom tool run by the agency's application can make the call and check its input.